Adding hooks to a Claude Code plugin starts with four tasks in order. The author picks events to respond to (PreToolUse, Stop and SessionStart are examples), then settles on flexible prompt-based hooks or deterministic command hooks. The configuration goes into `hooks/hooks.json`, after which scripts are written for any command hooks. These tasks are steps one through four of the nine-step implementation workflow in the hook-development skill of Anthropic's plugin-dev toolkit.